Before planning how an agent session should react to a turn that a safety classifier stopped, a developer should check the platform and the maturity level. The choice of model doesn't narrow things, because all models are covered. The platform does: only the Claude API and Claude Platform on AWS are listed. On both, the status is Beta rather than Available. These are the terms under which streaming refusals appear in Claude Managed Agents, where the `session.status_idle` event reports a refused turn.